**Which terms cover Claude API use: individual or company?**

*Q: I've used the Claude API at work for a while, and now I want to use it on my own too. I assumed the Commercial Terms were just for my employer and wouldn't follow me as a private person. Correct?*

A: No, that assumption is mistaken. Anthropic's Commercial Terms of Service govern use of the Claude API whether you represent a company or act only for yourself. Moving from your employer's work to a personal project doesn't change which terms apply: the Commercial Terms of Service cover API use in both cases. You're welcome to use the Claude API as an individual, and you do so under those same terms.